**What smoke tests should a Zoom Video SDK Web integration pass?**

The Zoom plugin for Claude, in Anthropic's knowledge-work-plugins repository, lists three short checks that it calls "Quick Probes" in its Video SDK Web preflight runbook. The first is that token issuance and the join flow succeed once end-to-end. The second is that audio and video publish-subscribe operations complete with the expected callbacks. The third is that leaving and rejoining works without leaked listener or stream state. Like the rest of that runbook, the probes are meant to be used before deep debugging.